**I upgraded Claude Code specifically to get a new feature, opened a session, and it isn't showing up. I assumed that once the version includes a feature, it's there immediately. Is that wrong?**

For some features, yes. Having the right version isn't always enough for the first launch, because Claude Code enables certain features through feature flags fetched from Anthropic. After you upgrade to a version that adds such a flag-gated feature, it can be absent from your first session on the new version.

If Claude Code fetches its flags during that session, it stores them on your machine, so the feature is available on your next start there. That doesn't apply when the session skips the fetch, as it does when the VS Code extension starts it while VS Code's telemetry setting is off.